Commuters using a bike-to-work app sometimes see `{"location": "San Francisco, CA"}` glued to the end of a friendly sentence in the chat bubble. The app's direct HTTP integration pours every streamed fragment into a single string.

A streamed Messages API message can contain prose and a tool call together, as separate content blocks distinguished by `index`. In a Claude Opus 5 response with a `get_weather` tool, index 0 is a `text` block: "Okay, let's check the weather for San Francisco, CA:" arrives through `text_delta` events, and a `ping` event appears in the middle of it. Index 1 is the `tool_use` block, whose arguments come through `input_json_delta` events.

The app should keep one buffer per `index`, note each block's `type` from `content_block_start`, display only the text block, and skip `ping` events. The tool runs only when the stop reason is `tool_use`.